**Q: I set up skills with the MCP TypeScript SDK and start my server with `server.connect()` like I always have. Claude shows no skills at all. What's wrong?**

The `server.connect()` call is the cause. If you call it with a Streamable HTTP or stdio transport, your server refuses `server/discover`, the request whose response declares the Skills extension, and Claude lists no skills. Serve with `createMcpHandler` or `serveStdio` instead.

The TypeScript SDK (`@modelcontextprotocol/server` 2.5.0) can handle the rest of the skills work for you. It declares the Skills extension, computes the digests for your skill files, and answers `skills/list`, `skills/get`, and `resources/read`. The setup steps are in the SDK's skills guide at https://ts.sdk.modelcontextprotocol.io/v2/servers/skills.